**The `"research"` server key in the guided demo**

`"research"` is the MCP server key of the guided demo in Anthropic's Python Agent SDK workshop (anthropics/agent-sdk-workshop). It is set in `build_options()` in `agent.py`. A server key is the dict key in `mcp_servers={...}`, and it becomes the middle part of each tool name, so the demo's tools are `mcp__research__*`. The breakouts use their category name as the key instead:

```
"research" → mcp__research__*
"support"  → mcp__support__*
```